# How to gate code execution for MCP-served skills

These steps are for developers of an MCP host that loads Agent Skills (directories containing a `SKILL.md` of instructions) from servers under the Skills Extension, SEP-2640 (created 2026-04-23, Final). The goal is the extension's "no implicit local execution" rule: skill content from a server never causes code to run on the host without explicit approval from the user for that particular skill.

1. **Classify the skill as riskier than a tool call.** Unlike remote tool invocation, a skill can land server-written files on the host's disk and direct the model to execute them with the host's own tools. The extension makes the higher-risk classification a MUST.

2. **Neutralize the fields that the host parses.** Declarative fields such as hooks and frontmatter scripts MUST be either ignored or held until the user approves.

3. **Gate the model's tool calls too.** While the model is acting on an MCP-served skill, calls to any host code-execution tool MUST pass the same approval gate. It makes no difference whether the skill body asks for a script bundled in the skill or for an arbitrary command.

4. **Drop permission-widening frontmatter.** A filesystem skill uses `allowed-tools` to declare the tools available while it runs. From a remote server, the same field is a request for elevated access on the host, so it MUST be ignored unless the user explicitly approved that grant for that skill. The same holds for any frontmatter field that widens tool or filesystem permissions.

5. **Keep the gate on cached copies.** An on-disk cache MUST live outside every path where filesystem skills are discovered. Content loaded from it still counts as having arrived over MCP, including after the host restarts and after the server disconnects.

Changes made after finalization appear in the current MCP specification.